Building a Node.js service that reacts to Zoom webhooks and then calls Zoom APIs through Rivet takes five steps. The developer begins by creating one or more Rivet module clients, and next registers handlers for webhook events. Third, the receiver or receivers are started and the `/zoom/events` endpoint or endpoints are exposed. Inside the event handlers, the code calls typed endpoint wrappers. Last, the service persists state and tokens and returns results the user can see. This sequence is the high-level flow of the Rivet Event-Driven API Orchestrator guide in the Zoom plugin for Claude.